About 2.1 times the cost for 1.7 more points, a gain at the edge of run-to-run noise, is what Anthropic measured for an advisor on its internal agentic-coding benchmark. Each attempt cost $2.92 USD, involved around 1.4 consultations, and the overall score reached 90.1%. Raising effort on the executor model delivers about the same trade, since the result falls near that model's own effort curve. The configuration was Claude Opus 5.5 at `high` effort as executor, advised by Claude Fable 5.1.